**Both projects have a memory note called contact.md. Which one wins in a merge?**

The note in your existing project wins. When you merge a duplicate imported project in Claude Desktop on third-party (3P), the duplicate's memory notes are copied into the existing project, and new tasks and scheduled tasks use them right away. If two notes share a file name, the existing project keeps its own. In Claude Desktop 20.12914.0 or later, the duplicate's note comes over as well, under a new name such as `contact-2.md`. The merge doesn't copy notes at all on versions before 6.6395.0 or when the disk is nearly full.